**Q: Web fetch refuses a URL with what looks like a password in the query string. Bug?**

That is intended behavior. Claude's web fetch tool will not fetch a URL that appears to contain a credential, such as an API key or a password. There is one exception: the fetch is allowed when that same credential appears in the system prompt or in the text of a user message.

So look at where the credential shows up in your conversation. If it arrived only inside an earlier web search result, for example, the exception does not apply and the URL stays off limits. The rule is one of the tool's safeguards against data exfiltration. It lowers that risk but does not remove it, so residual risk still needs careful consideration.